Phase 3 of Anthropic's create-cowork-plugin skill is called Design & Clarifying Questions. Its goal is to specify each plugin component in detail and resolve all ambiguities before implementation. Claude is told to ask targeted design questions for each component type in the plan, present them grouped by type, and wait for answers. When a user replies "whatever you think is best," the instruction is to provide specific recommendations and get explicit confirmation.